Teachers using a lesson-planning tool sometimes wait for a worksheet that never arrives. The tool is built on Claude Managed Agents, and its developer tries to catch declined requests by scanning the agent's text for phrases like "I can't help with that". The scan finds nothing in the failing cases.

Text matching looks in the wrong place. When a safety classifier declines a request, the result is a refusal, and a Claude Managed Agents session reports it through the `session.status_idle` event. That event fits because a refusal finishes the turn and leaves the session idle.

The fix belongs in the code that processes session events. On each `session.status_idle` event, it reads `stop_reason.type` and `stop_details.type`, and it counts the turn as refused if either equals `refusal`. The tool can then tell the teacher that the request was declined and offer a chance to rephrase it.